After a month of prototyping against the Claude API, a ferry operator's booking assistant has to move to Microsoft Foundry. The developer, who forked the Messages API implementation from the open-source Claude for commerce blueprint, has been searching the code for the place where the platform gets chosen and is unsure how the model ID should be written afterward.

The deployment guide in the Claude for commerce repository (github.com/anthropics/commerce-agents) answers both questions. For each runtime path, meaning the Messages API, the Claude Agent SDK and Claude Managed Agents, it shows where the platform is selected and which model ID format is expected.

Microsoft Foundry is a valid target for the Messages API and Agent SDK runtimes, so the move is possible. The Claude Managed Agents path runs on the Claude API.